# Decision guide: searching and enriching with the RocketReach plugin

According to its listing in the Claude marketplace, the RocketReach plugin for Claude Code and Cowork helps users find the right people and companies with rich search and buyer signals, enrich accounts, and get verified emails, phone numbers and social profiles. Which component suits a request depends on what the user brings to it. Three cases follow.

**Can the target be stated as filters?**
Choose `build-list`. Its filters include title, seniority, department, industry, company size and location, among others. It can list people or companies, and it hands back a structured table that is ready for export.

**Is the target easier to describe in a sentence?**
Choose `prospect`. The user writes a plain-English description of their ideal customer. What returns is a table of decision-makers, in ranked order, with verified contact data.

**Is one specific company already known?**
Choose `enrich-company`. The company can be identified by its name, its domain, its LinkedIn URL or its ticker symbol. The returned profile includes the domain, employee size, location, revenue and industry, along with other firmographic data (facts that characterize a business).

**Telling `build-list` and `prospect` apart**
Both produce tables, so the choice rests on input and output:

- Input: `build-list` works from filters, and `prospect` works from a plain-English description.
- Rows: `build-list` returns people or companies, and `prospect` returns decision-makers.
- Table: the listing describes the `build-list` table as structured and exportable, and the `prospect` table as ranked.